**Q: Logs show a failed Claude API call lasting more than 15 seconds. Our PHP HTTP client timeout is 5 seconds. Bug in the SDK?**

That duration matches the expected behavior. The Claude API PHP SDK retries an attempt that times out, so the HTTP client's timeout bounds one attempt and not the whole call. The wall-clock ceiling is:

timeout × (`maxRetries` + 1) + backoff

Backoff is the wait between attempts. With `maxRetries` at its default of 2, the SDK makes up to three attempts, and three attempts of 5 seconds come to 15 seconds before the backoff is added. To shorten the total, lower the timeout on the HTTP client, lower `'maxRetries'` in `requestOptions:`, or change both, and leave some room for backoff in whatever limit you are planning around.